**Q: Anthropic published a six-step process for big code migrations with Claude Code. Did both of the engineers it features actually work that way?**

Not exactly. The six steps in Anthropic's July 16, 2026 article, "How Anthropic runs large-scale code migrations with Claude Code," mostly follow the methodology Jarred Sumner used to port Bun from Zig to Rust, with reviews and gates at each stage.

Mike Krieger's Python-to-TypeScript port had a similar overall structure and similar loop workflows, but he sequenced it differently. He ran the entire migration end to end, revised the rules and the workflow based on the results, and ran it again. He discarded the output each time until the third run.